**Q: I assumed the training side of Defense.com Threat Analysis is just the four session tools. Am I missing anything?**

You're missing three tools. Defense.com Threat Analysis, the Claude marketplace plugin that connects Claude to a Defense.com portal, does have four tools for its interactive security training sessions: `start_training_session`, `submit_training_answer`, `get_training_hint` and `get_training_session_status`. Besides those, it offers these training and awareness tools:

- `generate_training_questions`
- `get_training_for_threat`
- `get_security_awareness_brief`

Their names refer to training questions, training for a threat and a security awareness brief. Adding the three to the four session tools brings the plugin's training and awareness tools to seven, out of sixteen tools on its marketplace listing.